# Code review: a Python refresh routine for Linked billing tokens

This review covers a service that refreshes customers' OAuth tokens for Claude Platform Linked billing, part of the Claude Platform OAuth beta. The app authenticates with a client assertion, a JWT from its identity provider stored in the file that `CLIENT_ASSERTION_FILE` names. The approved excerpt follows.

```python
def client_assertion() -> str:
    return Path(os.environ["CLIENT_ASSERTION_FILE"]).read_text().strip()

request = {
    "grant_type": "refresh_token",
    "refresh_token": tokens.refresh_token,
    "client_id": CLIENT_ID,
    "client_assertion_type": JWT_BEARER,
    "client_assertion": client_assertion(),
}
held = replace(tokens, on_hold=True, hold_reason="lost")
save_tokens(connection_id, held)
issued_at = int(time.time())
response = httpx2.post(TOKEN_URL, json=request, timeout=REQUEST_TIMEOUT)
# error handling omitted
body = response.json()
expires_at = issued_at + body["expires_in"]
refresh_expires_at = issued_at + body["refresh_token_expires_in"]
```

**Request body.** There is no `scope` key, which is correct. A refresh should not send that parameter.

**Assertion.** `client_assertion()` is called while each request is built, so the file is read anew for every refresh. Caching the value at startup would break that rule.

**Timestamps.** `issued_at` is taken before the POST. Both expiry times therefore count from the moment of sending, with `expires_in` for the access token and `refresh_token_expires_in` for the refresh token.

**Hold.** `on_hold` marks a refresh token that might already have been used and must not be sent again, since resending can end the customer's link. It is saved first so that it survives a crash mid-refresh. `hold_reason` is `lost` or `invalid_grant`.

**Follow-up.** The code that runs when a suspension ends must clear `on_hold` only for connections whose `hold_reason` is `invalid_grant`. Ports should use `onHold` and `holdReason` in TypeScript, Java and PHP, or `OnHold` and `HoldReason` in C# and Go.